Every call that reaches Fatima's support team already has a case number. As operations lead, she finds it awkward that agents must also collect a separate code before viewing a customer's browser, and she asks whether the case number could do that job.

With the Zoom Cobrowse SDK it can, through Bring Your Own PIN (BYOP), in which the company's app supplies the join code instead of Zoom generating a 6-digit one. According to the SDK's get-started guide in the Zoom plugin, BYOP enables three things: integration with existing support ticket systems, the use of case or ticket IDs as PINs, and npm integration for a custom agent UI.

A custom PIN is 1-10 characters, letters and numbers, so Fatima's case numbers have to fit that format. Her developers add `"enable_byop": 1` to the JWT payload and pass the ID as `customPinCode` to `session.start`.